After a long overnight run, Sofia wants to draw a family tree of the agents involved: which helper was started by which other helper. All she has is the session data saved on disk, and she has been matching timestamps to guess the relationships.

The Claude Agent SDK for TypeScript records the link. Version 0.3.202 added a `parent_agent_id` field to subagent session messages, for building depth-2+ agent trees (subagents beneath subagents) from disk-persisted metadata. Sofia can group the saved subagent messages by `parent_agent_id` and attach each subagent to its parent. Deep trees also depend on a later change: in version 0.3.217, subagents stopped spawning nested subagents by default, with the depth cap lowered from 5 to 1, and setting `CLAUDE_CODE_MAX_SUBAGENT_SPAWN_DEPTH` allows deeper nesting.